On Claude Platform, the term extended thinking refers to one narrow form of thinking, built for earlier Claude models. The developer attaches a fixed token budget to every Messages API request, and Claude spends thought against that budget before it begins writing the answer. The only reason to reach for it is a model that has no adaptive thinking. The feature is deprecated, and Claude 4.7 and later models return a 400 error when a request uses it.